**Q: I assumed I'd download a service account key and store it in GitLab so Claude Code can reach Google Cloud's Agent Platform. Isn't that required?**

It isn't. With Workload Identity Federation, a Claude Code job in GitLab CI/CD (currently in beta) needs no stored service account keys. GitLab mints an OIDC identity token for the job, and Google Cloud, configured to trust GitLab OIDC, lets the job impersonate a service account.

Two precautions go with this setup. Use repository-specific trust conditions, so that the trust is tied to your repository. Also use a least-privilege service account, meaning a dedicated one with only the Google Cloud's Agent Platform roles that the job requires.